**curl example for making a service account a workspace admin?**

This calls the Claude API's beta method Add Workspace To Service Account:

```bash
curl https://api.anthropic.com/v1/organizations/service_accounts/$SERVICE_ACCOUNT_ID/workspaces \
    -H 'Content-Type: application/json' \
    -H 'anthropic-version: 2026-10-21' \
    -H "Authorization: Bearer $ANTHROPIC_API_KEY" \
    -d '{
          "workspace_id": "workspace_id",
          "workspace_role": "workspace_admin"
        }'
```

Set `SERVICE_ACCOUNT_ID` to the service account's ID and replace the placeholder value `workspace_id` with your tagged workspace ID (`wrkspc_...`). Despite its name, `$ANTHROPIC_API_KEY` must hold an OAuth access token with the `org:admin` scope, obtained from `ant auth login --scope org:admin` or a workload identity federation rule. An Admin API key is not accepted. If the account is already an explicit member of that workspace, this request changes its role to `workspace_admin`.